An administrator asked to limit how much every individual member spends might first think of Claude Enterprise project tags, since those beta labels on claude.ai projects deal with cost. Tags classify usage and cost by your organization's codes for reporting, which answers where the spend belongs. A limit set member by member is handled elsewhere, by the Spend Limits API.